**Is `bash` the only way for a Claude Managed Agents agent to look through a codebase? I assumed it had to shell out for every search.**

It has dedicated search tools as well. The prebuilt toolset `agent_toolset_20260401` includes three tools for shell work and local search:

- `bash` executes bash commands in a shell session.
- `glob` does fast file pattern matching with glob patterns.
- `grep` searches text with regex patterns.

To locate every test file in a repository, `glob` matches the files by pattern. To find each line that mentions a function name, `grep` searches the text. Running the test suite is a command, so that falls to `bash`. Each tool can be configured individually with `enabled: true/false`.